Finding a qualified lawyer to review a draft before filing depends on jurisdiction. Someone in the US would go to the state bar, someone in England & Wales to the SRA or the Bar Standards Board, and someone in Scotland, Northern Ireland, Ireland, Canada or Australia to the Law Society. In each case the route is the regulator's referral service, described as the fastest place to start. That guidance for non-lawyers is written into brief-section-drafter, a skill in the litigation-legal plugin of Anthropic's claude-for-legal repository.